"One key for everything, or something different at launch?" The question comes from the developer of a thrift-store pricing helper for iPhone, who tests in the Simulator today and plans a public release later.

Claude for Foundation Models, the beta Swift package for using Claude via Apple's Foundation Models framework on the OS 27 betas, expects different credentials at each stage, all set through the `auth:` parameter of `ClaudeLanguageModel`.

For her Simulator work, App Attest is out, since it doesn't work there. Developing without it takes a Developer API key from the Claude Console, scoped to a single workspace and supplied with `.apiKey`.

For release she has two routes. `.appAttest` uses App Attest and lets her ship with no back end. `.proxied` sends requests through a proxy on a back end she runs herself.